Before every commit, Yuki, a mobile developer, opens a Claude conversation in VS Code and types the same request to look over her work. She keeps the sentence in a notes file and pastes it in each time.

The Claude Code VS Code extension can fill it in for her. Its URL `vscode://anthropic.claude-code/open` opens a Claude Code tab, and the optional `prompt` query parameter carries text to pre-fill in the prompt box. The text must be URL-encoded, so spaces become `%20`. On her Mac she puts this command in a shell alias:

```bash
open "vscode://anthropic.claude-code/open?prompt=review%20my%20changes"
```

The tab opens with "review my changes" in the prompt box. The prompt is pre-filled but not submitted automatically, so Yuki can add a detail about today's work and then send it herself.